A freelance developer has just watched an agent turn a checkout error into a pull request, and she asks Claude Code what else the setup could do for her client. She is using the Sentry autofix quickstart (`managed-agents/sentry-autofix` in anthropics/claude-quickstarts), a server that starts one Claude Managed Agents session per new Sentry issue. Its CLAUDE.md tells Claude to offer extensions only after this base loop works, and to ask which ones the user wants. There are seven to choose from: Outcomes, where a grader checks each fix; Seer webhooks, which start from Sentry's finished root cause analysis; `SessionToolRunner` in place of the hand-written event loop; an alert for a lapsed Sentry grant; a Slack post with the pull request URL; a tool that asks to turn off a feature flag; and an hourly schedule instead of webhooks.